**Q: Called a helpline I found through Claude. Stuck on hold. What now?**

High demand sometimes means wait times at crisis helplines, and you have three ways to handle it. You can stay on the line. You can try reaching out by a different method, for instance online chat instead of phone. Or you can contact an alternative helpline: claude.findahelpline.com, the directory behind Claude's crisis resources, lists multiple options for most locations.

For a medical emergency, an active injury, or immediate physical danger, contact emergency services (911 in the US and Canada, 112 in much of Europe) or go to your nearest emergency room.